**Fallback alerting in `oncall-setup`**

Fallback alerting in Anthropic's oncall-kit covers a page-severity finding that cannot page, either because no `pager` is bound in `STACK.md` (the file mapping capabilities to tools) or because the page call fails. The `oncall-setup` skill offers three options: @-mention the escalation group in the on-call channel, post to a designated always-watched channel, or hold for the morning log, which is sane only for teams with no off-hours expectations. It warns that Slack @-mentions don't penetrate Do-Not-Disturb, so an @-mention fallback is business-hours-grade coverage. The choice is recorded in `ONCALL.md` and never invented mid-incident.